A computer use loop can stop early if Claude requests only a bash or text editor call and nothing answers it. Consider a Python SDK request to the Claude API that declares three tools:

```python
tools=[
    {"type": "computer_toolset_20260801"},
    {"type": "text_editor_20250728", "name": "str_replace_based_edit_tool"},
    {"type": "bash_20250124", "name": "bash"},
]
```

Anthropic's example agent loop was written for the first entry alone, and it treats an empty result list as task completion. The other tools' `tool_use` blocks therefore need handling in the same pass as the computer actions, since the example's helper that runs calls, `process_tool_calls`, responds to computer use members only.